The data-story skill belongs to the Zebra BI plugin for Claude and turns a dataset into an IBCS data story, where IBCS is the notation used by Zebra BI visuals. The story is told in the conversation itself. It consists of one key message, supporting messages, and one Zebra BI dashboard with a chart for each.